**How long to wait after a Zoom 429**

A rate-limited Zoom REST API client can take its wait time, in seconds, from the `Retry-After` response header and fall back to 2 raised to the attempt number if the header is missing:

```javascript
const retryAfter = response.headers.get('Retry-After') || Math.pow(2, attempt);
await sleep(retryAfter * 1000);
```

Here `sleep` is a helper that pauses for the given milliseconds. The request is then tried again, with `maxRetries` defaulting to 3, and "Max retries exceeded" is thrown after the last attempt. This logic belongs to `apiCallWithBackoff(url, options, maxRetries = 3)`, an example in the Zoom plugin's common-errors reference in Anthropic's knowledge-work-plugins repository.